The `metrics` list in `.claude/hillclimb/<flow>/_state.json` does two jobs for a `/claude-api build-eval` report. It declares metric ids and labels so the report knows which columns to draw, and its order selects the headline metric. The first entry with `kind: "binary"` wins; if there is none, the first entry does. That headline is what the Summary tab, the lite report, the trajectory file and `--verify` track. Listing a constant format check first would push aside the metric that matters for the Claude app.